**`sessions.events` versus `sessions.threads.events`**

`sessions.events` and `sessions.threads.events` are the two event resources in the Claude Managed Agents (beta) SDK. The first covers a session's events and has `list`, `send` and `stream`. The second covers the events of a thread within a session and has only `list` and `stream`, with no `send`. Those names apply to Python and TypeScript under `client.beta`; Go calls the streaming method `StreamEvents` on both.

```python
# Python
client.beta.sessions.events.send
client.beta.sessions.threads.events.stream
```

```go
// Go
client.Beta.Sessions.Events.StreamEvents
client.Beta.Sessions.Threads.Events.StreamEvents
```